**Q: My connection to a Claude Managed Agents session dropped for a bit. I reopened the event stream and carried on. Doesn't SSE resend whatever I missed?**

No. The Managed Agents session event stream uses server-sent events (SSE) with no replay. When you call the stream endpoint again after a drop, the new stream starts from "now". Every event the session emitted while you were disconnected is missing from it, and nothing tells you so: the loss is silent. To recover, fetch the session's event history with `events.list()` (in the TypeScript SDK, `client.beta.sessions.events.list(session.id)`) before you consume the new live stream, then dedupe on event ID.